At a regional water-taxi company, outbound web traffic goes through an intermediary server, and the developer connecting the crew-roster system to claude.ai planned to add its address to every container. In a Claude Enterprise MCP tunnel on Docker Compose, such a forward proxy is configured on two services only, `tunnel-client` and `setup`:

```yaml
setup:
  environment:
    HTTPS_PROXY: http://proxy.example.corp:3128

tunnel-client:
  environment:
    TUNNEL_ID: ${TUNNEL_ID:?}
    HTTPS_PROXY: http://proxy.example.corp:3128
```

`tunnel-client` already has an `environment` key, so the line joins it. The `setup` service has none, so he adds one. If he had deleted `setup` to use the company's own server certificate, he would skip it and edit only the client. `mcp-proxy` gets no such line, and a network without a forward proxy skips this step entirely.